**My chat app sits on a spinner for seconds while Claude answers. Is there a way to show something sooner?**

Yes, stream the reply. A regular `client.messages.create()` call to the Claude Platform Messages API (Python SDK) doesn't return until Claude has written the entire answer, so your app has nothing to display in the meantime, and that wait can last several seconds. With streaming, the reply reaches your app a few words at a time, and you can put those words on screen as they come in. Your users start reading while Claude is still writing the rest. How much sooner the first words appear isn't fixed, since timing differs from one request to the next. In Python, you switch by calling `client.messages.stream()` in place of `client.messages.create()`.